**Don't Claude tools in Java need to be self-contained, with all their logic inside the input class? My inventory lookup depends on an object I build at startup.**

They don't. With the tool runner in Anthropic's Java SDK (currently beta), the input class describes the arguments, and the work happens in a lambda passed to `BetaRunnableTool.of`. Being a lambda, it can use objects that your application created elsewhere, such as a database client or an API wrapper. In this sketch, `InventoryService` is your own existing class with a method that returns a `String`:

```java
@JsonClassDescription("Check the stock level of a product")
static class CheckStock {
    @JsonPropertyDescription("Product code")
    public String code;
}

InventoryService inventory = new InventoryService();

BetaRunnableTool checkStock = BetaRunnableTool.of(
    CheckStock.class,
    input -> BetaToolResultBlockParam.Content.ofString(
        inventory.stockLevel(input.code)));
```

The `inventory` instance is constructed outside the lambda and used inside it each time Claude calls the tool.